A legal operations specialist is writing an internal guide for her department's lawyers. She wants to tell them which choices to expect at the end of a review of withheld documents, and whether that menu is always the same.

The privilege-log-review skill in the claude-for-legal litigation-legal plugin closes with a next-steps decision tree, a set of options from which the lawyer picks. The tree has five default branches: draft the X, escalate, get more facts, watch and wait, and something else. Her guide should not present these as fixed, because the skill calls them "a starting point, not a lock-in." Claude is told to customize the options to what the review just produced, so the choices a lawyer sees may differ from one privilege log to the next.